**Q: We run two Claude Fable 5.1 deployments, one with betas enabled and one without. Where does the "batch your tool calls" sentence sit in each?**

With the beta header `mid-conversation-system-clear-at-2026-08-21`, it becomes its own entry: a turn-scoped system message (one the Claude API clears once a later user message exists), placed right after the user message that holds the tool results.

```python
BATCH_NUDGE = (
    "First privately list what you need next; then request every item "
    "that doesn't depend on another's result in this one response."
)
messages.append({"role": "user", "content": tool_results})
messages.append(
    {"role": "system", "content": BATCH_NUDGE, "clear_at": "next_user_message"}
)
```

On the deployment without the beta, the sentence stays inside the user message. Put it in a text block that comes after the `tool_result` blocks in that same message.